**Which workloads should stay behind when the rest move to Claude Opus 5.6?**

Two needs can justify keeping part of an application on an earlier model: very long batch output, and fast mode, which the Messages API requests with `speed: "fast"`.

**Does a batch job need more than 128,000 output tokens in one turn?**

Extended batch output is the option that raises the `max_tokens` cap of a batch request to 300,000 through the `output-300k-2026-03-24` beta header. It works on Claude Opus 5.5, 5, 4.8, 4.7 and 4.6 and on Claude Sonnet 5.5 and 5. Claude Opus 5.6 doesn't have it, and a batch request with `max_tokens` over 128,000 returns an error whether or not the header is present.

- If the output fits, set `max_tokens` to 128,000 or less and migrate.
- If a single turn must be longer, keep that job on its current model.

**Does a workload need fast mode where Claude Opus 5.6 doesn't offer it?**

This question applies to code coming from Claude Opus 5.5 or Claude Opus 5.

- If speed is the priority, use Claude Opus 5.5 for those requests.
- If the newer model is the priority, send them to Claude Opus 5.6 at standard speed.

**Is the workload on Microsoft Foundry and coming from Claude Opus 5.5?**

There the speed belongs to the deployment and not to a request parameter, so the same choice becomes a choice of deployment.

- For fast mode, retain the `claude-opus-5-5-fast` deployment.
- For standard speed, call a `claude-opus-5-6` deployment.